**How the refusal-fallback middleware walks its model list**

The Anthropic SDK refusal-fallback middleware (`BetaRefusalFallbackMiddleware` in Python) reacts to a turn that ends with `stop_reason: "refusal"`, as happens when a safety classifier blocks Claude Fable 5. It resends the turn to the next model in its fallback list. Should that model refuse as well, it moves further down the chain. When every entry has refused, the middleware surfaces the original refusal and does not raise an error.